**Decision guide: self-hosted sandboxes or self-hosted Managed Agents?**

Claude Managed Agents is hosted entirely by Anthropic by default, an option called cloud sandboxes. Two other options move parts of it to you. Sandboxes are the isolated workspaces where an agent's tools run, and the service is the API, agent loop, and storage. These questions identify the right option.

**Must agents, sessions, and session history be stored on your own infrastructure?** If so, choose self-hosted Managed Agents, because the storage belongs to the service and this is the option in which you host the service.

**Must model calls go to a particular inference provider?** Self-hosted Managed Agents can send them to Amazon Bedrock, Claude Models on Google Cloud (Google managed), Microsoft Foundry, or your own model gateway. With cloud sandboxes and with self-hosted sandboxes, the model is hosted by Anthropic.

**Is tool execution the only thing that has to happen on your machines?** Then self-hosted sandboxes are the fit. You provide the workspaces and Anthropic keeps operating the service.

**Can the team take on the operating work?** Self-hosted Managed Agents makes you the operator of a server, its database, and your sandboxes. You run and secure all three, and you install every release yourself.

**Does the application depend on a hosted-only feature?** Your server has the same API as the hosted service, so the SDK and the `ant` CLI work against it and the rest of the Managed Agents documentation applies. Some features are nevertheless available only on the hosted service, so compare the differences with your requirements before committing.